Before writing any application code, a freelance developer wants to check from her terminal that yesterday's test upload of a client brochure reached the Claude API. She has an API key and curl, and nothing else installed.

One request to List Files, the `GET /v1/files` endpoint of the beta Files API, settles it. On the Claude API the host is `api.anthropic.com`, the version header is `anthropic-version: 2026-10-21`, and the key goes in an `Authorization: Bearer` header read from the `ANTHROPIC_API_KEY` environment variable:

```bash
curl https://api.anthropic.com/v1/files \
    -H 'anthropic-version: 2026-10-21' \
    -H "Authorization: Bearer $ANTHROPIC_API_KEY"
```

A successful 200 response returns JSON with a `data` array, where she can look for her brochure under `filename`. A page holds 20 items by default, so a non-null `next_page` cursor means more files remain to check.